A graduate student closed his terminal on Friday in the middle of cleaning up an analysis script with Claude Code. On Monday he is about to start over and retype everything they had worked out, because a new session begins without the earlier conversation.

Resuming the session saves him the retyping. Either of these commands reopens a saved Claude Code session:

```
claude --continue
claude --resume
```

A resumed session keeps the same session ID, and his new messages are appended to the existing conversation, so Friday's discussion and Monday's form one continuous history. This works because Claude Code saves conversations locally as he works. Resuming does add to the original session; if he wanted to leave Friday's conversation untouched, he would fork it with `--fork-session` or `/branch`, which copies the history into a new session ID.